**Telling who invoked a computer tool call**

A mouse action in the beta Messages API's computer toolset can be invoked by the model itself or by a server tool acting on the model's behalf. To see which party made a given call, look at the tool-use block that carries it, such as `BetaComputerLeftMouseUpToolUseBlock`. The information sits in a field that is not required to be present, named `caller`, whose type in the Claude API reference is `BetaToolUseCaller`.

```
BetaComputerLeftMouseUpToolUseBlock
  name: "left_mouse_up"
  toolset_name: "computer"
  caller: optional BetaToolUseCaller
```